A Claude Platform administrator at an engineering firm manages her organization's Workspaces with a Java provisioning tool. One Workspace is meant to run without retained data, and the tool's dropdown of storage options, written against an older SDK, has no entry that expresses this.

The setting involved is `safeguards_storage` on the Workspace. Version 3.25.0 of the Anthropic Java SDK, released 2026-12-18, added `none` as a value of `safeguards_storage` for zero data retention.

She upgrades the tool's SDK dependency to 3.25.0 or later and adds `none` to the options that it offers for `safeguards_storage`. Any part of the tool that reads a Workspace's settings back and displays them should also recognize `none`, because a list of values written before that release will not include it.